# An Inference hooks request on the wire, annotated

This is roughly what an AI security server receives from Anthropic before inference starts, in a Claude Enterprise organization that uses Inference hooks. The headers are abridged.

```text
POST /claude/verdict
Content-Type: application/json
User-Agent: anthropic-dlp/1
Accept-Encoding: identity
webhook-id: req_abc123
```

```json
{
  "type": "prompt",
  "request_id": "req_abc123",
  "tenant_id": "11111111-1111-1111-1111-111111111111",
  "actor": {
    "type": "user",
    "id": "user_01AbCdEfGhIjKlMnOpQrStUv",
    "email_address": "alice@example.com",
    "groups": [{ "name": "Finance" }]
  },
  "source": { "application": "claude-ai", "client": "web" },
  "session_id": "22222222-2222-2222-2222-222222222222",
  "model": "claude-sonnet-4-5",
  "messages": [
    {
      "role": "user",
      "content": [
        { "type": "text", "text": "List the key figures in this file." },
        {
          "type": "attachment",
          "file_name": "q2-report.txt",
          "media_type": "text/plain",
          "size_bytes": null,
          "text": "Q2 revenue grew 14% quarter over quarter..."
        }
      ]
    }
  ],
  "metadata": {}
}
```

**Fixed headers.** `Content-Type`, `User-Agent`, and `Accept-Encoding` come with every request, with exactly these values. Custom request headers set by the administrator would appear alongside them.

**`webhook-id`.** Its presence shows that this organization has a signing secret; without one, no `webhook-*` signature headers are sent. The value repeats the body's `request_id`, which is opaque and identifies this one frame.

**`actor`.** This is the principal the request is attributed to. Here all three details are filled in, but `id`, `email_address`, and `groups` can each be null. The same account keeps the same `id` from request to request.

**`source`.** `application` names the Claude product and `client` names the kind of app.

**`messages`.** The transcript runs up to the current model call. Each entry pairs a `role` with a `content` array, and each block declares its `type`. The user's turn has two blocks: the typed instruction and an attachment, whose `size_bytes` is null even though its `text` is present.